**The `details` object on External Keys errors**

Every error defined for the Claude API's External Keys endpoints carries a `details` object, and that object contains the error's `error_code`. The object's type depends on which of the four errors occurred:

- `external_key_in_workspace_policy` uses `ExternalKeyInWorkspacePolicyErrorDetails`.
- `external_key_validation_failed` uses `ExternalKeyValidationFailedErrorDetails`.
- `external_key_validation_timed_out` uses `ExternalKeyValidationTimedOutErrorDetails`.
- `external_key_changed` uses `ExternalKeyChangedErrorDetails`.

Each type name matches its code, followed by `ErrorDetails`.